**Q: Drive API responses kept missing the properties I wanted, so I put `fields=*` on every call in my sync loop. That's the normal fix, right?**

No. The google-drive-api skill in Anthropic's claude-tag-plugins repository reserves `fields=*` for exploring and says never to use it in production loops. The missing properties have a simple cause: in the Google Drive API v3 the default field set is minimal. The skill's endpoint reference advises passing `fields=` on every request and naming exactly the response fields that you need. For a file, those names come from the File resource, such as `id`, `name`, `mimeType` and `modifiedTime`:

```
GET /files/{fileId}?fields=id,name,mimeType,modifiedTime
```

Use the wildcard while you learn what a response can contain, then replace it with an explicit list.